**Q: I'm new to this. How do I get Claude to browse inside the desktop app, and will it ask before it starts clicking around on a site?**

Open Settings in the Claude desktop app and set the built-in browser, the browser panel inside the app, as your preferred browser. Then ask Claude to use a website, such as "Find the opening hours and phone number on this restaurant's site."

The first time Claude acts on a given site, you get three choices: allow it once, allow it always for that site, or deny it. Auto mode is the exception. In Auto mode, Claude acts on most sites without asking you first.